Reports by project and project tag in Claude Platform's Usage and Cost Analytics API (beta, header `analytics-usage-cost-2026-08-24`) have no closing date for a month. No fixed date marks a month as final, so changes to a past month's rows are expected. Two checks that look like proof of completeness prove nothing here. The rows can add up to the total, and the response's `data_refreshed_at` timestamp (`dataRefreshedAt` in Java and PHP, `DataRefreshedAt` in C# and Go) can be later than the month's end, while the month is still incomplete.